**Q: I've run Sarek for years on smaller data, but whole genomes exhaust memory and DeepVariant won't use my GPU. What settings are suggested?**

For whole-genome sequencing (WGS) runs of the nf-core Sarek pipeline that run out of memory, the troubleshooting reference of the nextflow-development skill recommends 128 GB of memory and 16 CPUs. The skill belongs to the bio-research plugin in Anthropic's knowledge-work-plugins repository, and the flags it gives are these:

```bash
--max_memory '128.GB' --max_cpus 16
```

DeepVariant GPU issues have two suggested routes. You can ensure that the NVIDIA Docker runtime is configured, or you can run DeepVariant in CPU mode. The reference notes that CPU mode is slower.